**Q: regulatory-legal: where do I track open gaps and comment deadlines?**

The plugin, part of Anthropic's claude-for-legal repository, has a skill for each. `/regulatory-legal:gaps` opens the gaps tracker, which shows what has been flagged and not yet closed. `/regulatory-legal:comments` handles NPRM (notice of proposed rulemaking) comment periods: it reviews the ones that are open, logs decisions and tracks deadlines. Behind both sits gap-surfacer, a reference skill holding the shared framework for the gap tracker and the comment tracker. The gaps skill and the comments skill each load it.